**Stopping most callers from choosing what another service receives**

Say an internal service reads a request header that your self-hosted Claude Managed Agents server fills from session metadata, and the service acts on the value. Callers who shouldn't pick that value need a role that blocks it, and `user` does so by answering any attempt to set a forwarded key with `403`. The same holds for metadata forwarded in agent tokens. The few people trusted with these values can hold `developer`, which lets them set forwarded keys to anything.